Amara asked Claude Code for a cloud review of a pull request in a client's repository. The cloud session started and then failed, because the GitHub account linked to her Claude account had no access to that repository. Since then she has checked her access manually before each review.

Claude Code 2.1.248 (August 27, 2026) improved `/ultrareview <PR#>` to do this check itself. Before launch, it verifies that the GitHub account connected to the user's Claude account can access the repository. When it can't, the command explains how to fix the problem instead of failing after the cloud session has started.

For pull request 412, Amara runs:

```
/ultrareview 412
```

The account being tested is the GitHub account connected to her Claude account, so that is the one that needs repository access.